**Would switching models let me keep `temperature` after upgrading API versions?**

*We're moving to Claude API version `2026-10-21`. I remember sampling settings being a per-model issue, so can I just pick a Claude model that still takes `temperature`?*

That approach stops working at this version. From API version `2026-10-21` onward, the Messages API returns a 400 error on every model when a request contains `temperature`, `top_p` or `top_k`. Any one of the three is enough to trigger it.

Remove all three from your requests as part of the upgrade, and express what you wanted from them in the prompt. If you were after a particular style or format of answer, describe it in your instructions to Claude. Your memory matches earlier API versions, where Claude 4.7 and later models and Claude Mythos Preview can return a 400 error for these parameters.